Claude for Microsoft 365 supports a cross-app workflow that Anthropic describes as turning an email into a deliverable. It has five steps: triage email, open the brief in Word, build the model in Excel, make the PowerPoint deck, and draft the review invite. Context carries across each step, since Claude works inside Outlook, Word, Excel, and PowerPoint as one conversation.